**PyCharm on Windows can't be found from a Linux shell**

A data engineer keeps her Python pipelines in WSL2, the second version of the Windows Subsystem for Linux, and edits them in PyCharm on Windows. She starts Claude Code in her WSL shell, runs `/ide`, and gets "No available IDEs detected". A colleague with the same setup on WSL1 has no trouble.

The difference is networking. The IDE runs on the Windows host, so Claude Code inside WSL2 has to connect across to it. The usual cause of this message is WSL2's NAT networking or Windows Firewall blocking that connection. WSL1 uses the host's network directly and isn't affected.

She has two fixes. The recommended one is a Windows Firewall rule that allows WSL2 traffic. The other is switching WSL2 to mirrored networking, which requires Windows 11 22H2 or later.